`{"type": "computer_toolset_20260801"}` is a complete declaration of Claude's computer use toolset. Placed once in `tools`, it exposes all 17 member tools, the individual desktop actions such as `screenshot`, `left_click`, `type` and `zoom`. In the Python SDK:

```python
client = anthropic.Anthropic()

response = client.messages.create(
    model="claude-opus-5-6",
    max_tokens=1024,
    tools=[{"type": "computer_toolset_20260801"}],
    messages=[{"role": "user", "content": "Save a picture of a cat to my desktop."}],
)
```

The members aren't listed one by one in the request, and your application runs each call that Claude makes to them.